**Default state of automatic model switching**

Automatic model switching, which moves a flagged request to a less capable model, has a different default depending on where Claude Opus 5.6, Opus 5.5, or Opus 5 is used. In the Claude apps and Claude Code, it is on by default and can be turned off with the **Switch models when a message is flagged** toggle. On the Claude API, it is not active by default, and API customers must opt in and configure fallbacks.